**Same agent, same prompt, same workflow?**

*I've used deterministic pipelines for years. With Claude Managed Agents, I lost access to the dynamic workflow behind yesterday's slow run. If I send the identical task again, I can print the workflow from the second run and study that, right?*

That printout would describe the second run only. In Managed Agents (beta), a new run has a new workflow, so repeating the work does not recover the earlier one. Never have the agent run the work again for this purpose.

For the earlier run, use what the API still shows: its phases in `workflow_run.created`, each thread's first input (`agent.thread_message_received` on that thread's stream), and the `system` of agents the workflow defined. Any change you base on those is an inference from events and threads, and should be labelled as one.